**Q: I'm new to background sessions in Claude Code. I added `--bg` to my command and it said it couldn't tell whether that was a flag or text. Did anything launch?**

Nothing launched. When `--bg` or `--background` sits in a position where Claude Code can't tell whether you mean the background flag or plain text, the command starts nothing, prints this line and exits with code 1:

```text
Couldn't tell whether --bg is a flag or text here, so nothing was started. To start a background session put it first: claude --bg <prompt>
```

The line names `--background` if that is the form you typed. Run the command again in your shell with the flag first:

```bash
claude --bg --name nightly-audit "<task>"
```